Foundry deployments are addressed by deployment name, so a self-hosted Claude Managed Agents server on the `foundry` provider reaches one through a map that translates a model ID into that name. The same map serves `bedrock` and `vertex`, where it translates a model ID into the exact ID that the provider expects. No environment variable sets it. It goes in the server's YAML settings file as `inference.model_id_overrides`.